**Approved in the browser, but the Claude Science app doesn't continue**

When the browser's redirect can't get back to the retired Claude Science desktop app, sign-in stalls at claude.ai. In a browser tab or the Windows app, the way around that is signing in with a code through **Paste code instead**. A stall at the same point can also have other causes: the plan's access to the app has ended, the account isn't able to use the desktop app, or a Team or Enterprise organization has yet to enable Claude Science.